When you open a new session in Claude Code, the context window starts fresh, so knowledge has to be carried over from earlier sessions by some other means. There are two routes, and they differ in who does the writing. If you want to author standing instructions yourself, you put them in a CLAUDE.md file. If the knowledge comes from your corrections and preferences and Claude records it on its own, the mechanism is called auto memory.